After reading a preview of her civics lesson, a teacher wants the opening shortened and the group task swapped. A button labeled "make changes" would only cost her another exchange before she could say which ones.

For that reason, Anthropic's `k12-lesson-plan-creation` skill has Claude follow its quick draft, the lesson preview shown in chat, with a plain chat question. A typed reply can carry the changes themselves, and a picked option cannot. The skill's wording is: "Want anything different? Tell me here — or tell me to go ahead and I'll create the materials (lesson plan, student materials, and observation template, as editable, printable documents)."

When she types her two requests, Claude is to apply them to the draft in chat and present it again. The skill notes that changes are quick at this stage.